**Our finance sheet says the Claude eval hill-climb cost more than my `cost_usd` totals show. What did I miss?**

Check whether you counted failed attempts. In an eval hill-climb (the `/claude-api hillclimb` loop of changing a Claude-powered app, rerunning a fixed eval and comparing scores), an attempt that fails can still have billed usage, and that counts against the budget. Each variant records its failed attempts in an `errors.jsonl` sidecar file.

```text
cumulative spend = sum(cost_usd) over every vN/results.jsonl
                 + billed usage on failed attempts in each variant's errors.jsonl
```

Here `vN/` is the directory for round N's variant. Derive the total from those files whenever you need it, and never keep it in a counter that you maintain by hand or in the runner.